`claude_security_overlapping_projects_enabled` is the update type that the Claude Compliance API uses for the Claude Security "Overlapping projects" setting, which controls whether more than one project may cover the same code. It appears in the `updates` array of a `ClaudeOrganizationSettingsUpdated` activity from `GET /v1/compliance/activities`. Null in `current_value` means the setting is not set for the organization, and null in `previous_value` means it had not been set. In both cases the default, off, applies.

```json
{
  "type": "claude_security_overlapping_projects_enabled",
  "current_value": true,
  "previous_value": null
}
```